Seeing `404` errors after switching an SDK client from the hosted service to a self-hosted Claude Managed Agents server? Check which API the failing request targets. If it lies outside Managed Agents, as the Messages API does, your server doesn't serve it, so send it through a separate SDK client aimed at the Claude API or your inference provider. If the request is a Dreams call, delete it from the client code, because Dreams isn't available when you self-host.